**Hidden commands in Claude Code**

Hidden commands are a few Claude Code slash commands, such as `/heapdump`, that are available but kept out of the `/` command menu by design. Claude Code lists a hidden command only after you've typed its full name. Submitting that full name runs the command:

```
/heapdump
```

Being hidden is different from being unavailable. A hidden command works for you, whereas submitting an unavailable one gives "Unknown command" or a message stating the reason.